Anthropic's legal team reviews each blog, landing page, email or other piece of collateral before the company releases it publicly. The load is uneven: in the days leading up to a product launch, the marketing team can queue up dozens of different assets for review on a tight deadline. Those launch assets arrive on top of all the other marketing collateral already flowing through the review queue. Anthropic described this workload in its August 28, 2026 post "How Anthropic employees use Claude Tag."